**My impression is that Anthropic's August 2026 cyber defense announcement committed it to working with outside groups, government included. Is that accurate?**

That is accurate. In its August 21, 2026 announcement on bringing the cybersecurity capabilities of Claude Mythos 5 to more defenders, Anthropic named four groups that it said it would continue to work with: government partners, organizations, open-source maintainers, and the broader industry. The stated purpose of that work was "to build the resilient cyber infrastructure today’s highly capable AI models demand." The view that highly capable AI models demand such infrastructure is Anthropic's own, and the company framed the collaboration as ongoing work that it would carry forward.